After getting approval for a new analyst position, Tomasz, a finance director, needs it set up in Greenhouse with the right colleagues attached and a public posting that shows the correct city. He also wants to see what interviews applicants will go through.

Claude can do this through the official Greenhouse MCP server, the connector listed in the Claude marketplace. For jobs and job posts, the listing says Claude can create and update jobs, openings, hiring teams and job posts, including post locations. It can also review each job's interview plan and job boards. Tomasz can ask Claude in plain language to create the job and its opening, add the hiring team, set the post's location, and then show him the job's interview plan and job boards.